A weekly list of the plant's machines is sufficient for Claude for Manufacturing, the Anthropic plugin, when maintenance data comes by export rather than a live connector. For each machine the list gives `asset_id`, `asset_name`, `work_center`, `cell`, `make`, `model` and `install_date`. It travels as a separate file from the maintenance work orders, and the spec calls it the asset register, named `cmms_assets_<YYYY-MM-DD>.csv`.